**Isolating the settings block in a bash hook**

Before a bash hook reads individual settings from a file like `.claude/plugin-name.local.md`, it pulls out the YAML block enclosed by `---` lines. The wanted output is the text between those markers, with the markers left out. For Claude Code plugins, the plugin-settings skill in the plugin-dev toolkit of anthropics/claude-plugins-official does this with `sed -n`, a range from `/^---$/` to `/^---$/`, and a capture into `FRONTMATTER`, where `$FILE` names the settings file:

```bash
FRONTMATTER=$(sed -n '/^---$/,/^---$/{ /^---$/d; p; }' "$FILE")
```